**I assumed the set of reviewers in `/code-review` was fixed. Is there really no way to have it look at, say, performance?**

The set isn't fixed. In Anthropic's Code Review Plugin, you customize the review focus by editing the command file `commands/code-review.md`, where you can add new agent tasks or modify the existing ones. Performance is one of the README's own examples. It suggests four possible additions: security-focused agents, performance analysis agents, accessibility checking agents and documentation quality checks. Out of the box, the four review agents cover CLAUDE.md compliance, obvious bugs in the changes, and context from git history.